"Expect movement in cost and latency, with little change in the pass rate" is the sort of notice a developer should give a team before optimizing a Claude API application whose baseline is already at about 95% or above. Those gains are worth having, but they need announcing in advance, not after the rounds finish. The notice comes from the difficulty headroom check in Claude Platform's eval health checklist, applied to a hillclimb, the iterative tuning of a prompt or configuration against an eval.